Nothing happens when staff at a public library press Halt on a helper agent that has finished compiling a reading list. The developer suspects the button is broken.

It works as designed. In Claude Managed Agents (beta), each agent in a multiagent session has its own thread, and the button sends `user.interrupt` to one of them. When that thread is idle with stop reason `end_turn` or `budget_reached`, the interrupt is a no-op. The app can disable Halt for threads in those two states.

An idle session doesn't always ignore interrupts, though. On a self-hosted environment, a session whose worker failed the work item it claimed, for example through a memory-store mount error, also sits `idle`. There a `user.interrupt` re-queues the work so the next worker claim retries it. Separately, naming a terminated thread isn't a no-op; it returns a 400.